Before planning an integration that reads members' course records from Claude Academy (Anthropic's courses on using Claude), confirm that the organization qualifies. Being a Claude Enterprise organization is required, and it is not enough alone: an Enterprise organization with HIPAA readiness enabled is excluded. Only a Claude Enterprise organization without HIPAA readiness enabled can call the Admin API's Claude Academy enrollments endpoint.